For brevity, someone scripting access for a construction site-report summarizer entered just the first eight characters of its Azure identity's ID, the way people shorten commit hashes. The intent was to admit that single service to the Claude API.

Shortening is unsafe in a Workload Identity Federation rule. A wildcard or partial-GUID `subject_prefix` matches more identities than intended and should never be used with Microsoft Entra tokens. To limit the federation rule to one workload, set `claims.oid` to the managed identity's full object ID as an exact value:

```json
"match": {
  "audience": "<APP_ID>",
  "claims": {
    "oid": "9f8e7d6c-1a2b-3c4d-5e6f-...",
    "tid": "<TENANT_ID>"
  }
}
```

The `oid` above is abbreviated for display, and the real rule needs the whole ID. A `subject_prefix` containing that full object ID is equivalent, and the Claude Console wizard fills in both.